The gotchas file for the ad-manager skill in Anthropic's Small Business plugin shows a "good" way to report a campaign's return on investment. It places the conversions reported by the ad platform beside the leads, closed jobs and revenue in the CRM, the business's customer records. It advises steering by the CRM number, which is the conservative one and is tied to money actually collected. The platform's count would look better, the example explains, because it includes people who saw the ad and called later without clicking.